A Google Cloud external key in the Claude API is a CMEK config whose `provider_config` is a `BetaGCPExternalKeyConfig`. Its provider and its `key_name` cannot be changed at all through the beta Update External Key endpoint (`POST /v1/organizations/external_keys/{external_key_id}`). This restriction does not depend on attachment, so it applies even when no workspace references the config. The `display_name` of such a key remains editable.